**Q: Why is grow-pipeline asking me to approve some prospects as a separate group? They all looked like good fits to me.**

Those are prospects whose email address was inferred rather than verified. The `grow-pipeline` skill in Anthropic's Small Business plugin has them flagged and approved as their own group, and it says not to send to them in the same batch as verified addresses.

The concern is deliverability, not fit. According to the skill, bounces at volume damage the owner's sending domain for months, and that damage reaches their real customer mail. A separate approval lets you weigh that risk for the inferred addresses on their own, apart from your decision on the verified ones.